**Suppose the Claude Office add-in rejects our collector URL. It just falls back to sending telemetry to Anthropic, right?**

It does not fall back. When the Claude for M365 add-in refuses a custom OpenTelemetry collector's address under its address format rules, it stops exporting altogether: no traces and no logs go to your collector, and none go to Anthropic. Don't confuse this with another case. For a collector set in the Claude admin console, telemetry sent before the settings load, or after a failed read until a later one succeeds, takes Anthropic's allowlist-filtered path. A refused address has no such alternative, so if your collector receives nothing, check the address format.